**Q: What statuses can an incident have in the On-Call Kit?**

There are four, defined in the ONCALL.md policy template of Anthropic's On-Call Kit and grouped in two pairs. The open pair is `active` and `stale`. The closed pair is `mitigated`, meaning the fix is in and still being watched, and `resolved`, meaning done. The template asks teams to keep those two closed states distinct.

`stale` is easy to misread as a way of closing something. It means "this looks abandoned: fixed-but-never-closed, or genuinely dropped." The template describes it as a nobody's-watching alarm rather than a closure, which is why a stale incident still counts as open.